Dragging, pressing or releasing the mouse button, moving the pointer and scrolling need a pixel position in the Claude API's browser use tool. That is why `left_click_drag` (`from` and `target`), `left_mouse_down`, `left_mouse_up`, `mouse_move` and `scroll` handlers will receive a `CoordinateTarget`. The members `scroll_to`, `form_input` and `file_upload` instead need an element reference from `read_page` or `find`, the `RefTarget` shape. Only `hover` and the clicks (`left_click`, `right_click`, `middle_click`, `double_click`, `triple_click`) work with both, so those handlers in a `browser_toolset_20260801` application must support either shape.